The Chrome DevTools plugin's Claude marketplace listing gives three example prompts for performance and network tasks in a live Chrome browser. The performance examples are "Record a performance trace while I scroll the page and tell me what's slow" and "Run a Lighthouse audit on this page and summarize the results". The network example is "List all network requests made when the dashboard loads".